**What running Claude Code with `-p` is called**

A Claude Code run that uses the `-p` flag is in non-interactive mode. Some tutorials describe this as headless mode, a term that has been replaced. Nothing about the flag or its behavior differed after the rename, so a `-p` invocation written under the earlier name works the same way. When searching the Claude Code docs, use "non-interactive mode".